**LlamaIndex + Claude: where does my API key go?**

In the environment variable `ANTHROPIC_API_KEY`. The Claude Cookbook's SubQuestionQueryEngine recipe from March 1, 2024, a Python notebook that answers questions across several documents with LlamaIndex, sets it before it creates the LLM:

```python
import os
os.environ["ANTHROPIC_API_KEY"] = "YOUR Claude API KEY"
```

Replace the placeholder string with your own Claude API key. The recipe doesn't pass the key as an argument anywhere; its LLM is built afterwards with only a model name, `Anthropic(model="claude-opus-5-5")`, imported from `llama_index.llms.anthropic`.